**What `Signed in to the organization` means in Claude Code**

Seeing `Signed in to the organization` in the terminal tells a Claude Code user that the organization chosen in the browser was signed in to successfully. The browser selection follows a shell command:

```bash
claude auth login
```

The flow depends on an Owner having enabled it for the organization's provider or gateway, and on a Claude Code version that meets its requirement. It is the Enterprise Admin Console sign-in.